A marketer who needs a ranked list of search engine optimization (SEO) work, divided into quick wins and strategic investments and ready to act on right away, can get one from Anthropic's Marketing plugin. To build that plan, the audit researches keywords, analyzes on-page elements, looks for content gaps, checks technical issues and compares the site with competitors. The skill that does this is `seo-audit`, run as `/seo-audit`, in the GitHub repository anthropics/knowledge-work-plugins.